**Trying out a newly defined MCP prompt**

After adding a prompt (a pre-written instruction template) to a Model Context Protocol (MCP) server, a developer can run it with sample values. The procedure is to pick the prompt and fill in the parameters it requires, for instance setting `doc_id` to `outlook.pdf` for a document-formatting prompt. The place to do this is the Prompts tab of the MCP Inspector.